# Design note: limiting what Claude Code plugins can do

Marketplace lists decide where Claude Code plugins come from. A separate group of managed controls narrows what plugins can do on a machine. Each covers one capability and has a stated boundary.

**Running a command to install.** A plugin with a `command` source installs by executing a command on the user's machine. With `disableCommandPluginSources`, such plugins can't install or update, and terminal sessions stop loading them. `headersHelper` commands are blocked as well, while other source types aren't.

**Running hooks.** `allowManagedHooksOnly` restricts which hooks run. Hooks that belong to plugins users enable themselves aren't trusted under it.

**Running a mod's hooks.** `allowManagedModsOnly` stops any installed mod that doesn't count as the organization's from running its hooks. It's configured differently from the rest: it is an option on a built-in plugin, set under `pluginConfigs` in managed settings. A plugin containing a mod can still be installed, and preventing that is the job of the marketplace keys such as `strictKnownMarketplaces` and `blockedMarketplaces`.

**Declaring allowed tools.** A plugin's skills and commands can carry an `allowed-tools` field. `allowManagedPermissionRulesOnly` makes Claude Code ignore that field, except for exempt sources. The plugin itself still loads.

**Pushing channel messages.** Claude Code has a default list of plugins allowed to push channel messages. `allowedChannelPlugins` replaces that default with the organization's list, and it requires `channelsEnabled: true`.